`status: "running"` on a `tool_result` block tells Claude that a tool call has not finished. With async tools on the Claude Messages API, this status is not limited to the first answer to a call. A late result, meaning a further `tool_result` sent afterward with the same `tool_use_id`, can carry it too. Such a block is a progress update: it hands Claude new output and leaves the call open.

```json
{
  "type": "tool_result",
  "tool_use_id": "toolu_07",
  "content": "Job 4: still building. 3 of 8 packages compiled.",
  "status": "running"
}
```